`Effort level: auto (currently <level>)` from Claude Code's `/effort status` means an effort level is still being sent. If your goal is to send none, lift any cap on your effort level. For the `maxEffortLevel` setting, remove it or set it to `max`. For a per-role limit, ask an organization admin to raise it to `high` or above, and restart Claude Code afterward.